Priya maintains a small help desk app for a furniture retailer. A colleague has built a separate program that looks up order documents and offers those lookups as tools through the open MCP standard. Priya's app has no way to talk to it, so she has been pasting its output into prompts by hand before sending them to Claude.

Her colleague's program is an MCP server, and the missing piece is an MCP client. The client is the component that lets an application communicate with an MCP server and access its functionality. It sits between Priya's application code and the server as a bridge, exposing what the server can do both to Claude and to other parts of her system. In Python, the connection itself is the client session from the MCP Python SDK, which handles the low-level communication with the server.